Every tool event gets identical treatment in a food-truck menu manager: log it, and if it names one of the app's own functions, call that function. The developer needs a signal that separates calls to wait on from calls to run.

Tool events in a Claude Managed Agents stream carry that signal in `evaluated_permission`. On an `agent.tool_use` or `agent.mcp_tool_use` event, the value `"ask"` means that the call is paused for the client's decision, which is sent as a `user.tool_confirmation` event. On an `agent.custom_tool_use` event, where the client's own code is the tool, the field decides whether the client runs it.

```python
if event.type == "agent.custom_tool_use":
    if event.evaluated_permission == "allow":
        output = call_tool(event.name, event.input)  # your code
elif (event.type == "agent.tool_use" or event.type == "agent.mcp_tool_use") and event.evaluated_permission == "ask":
    ...  # send user.tool_confirmation
```

In this Python loop, seeing a custom tool event is not enough reason to execute it.